**Q: I'm pretty new to all this and was scrolling through the Code with Claude sessions. There's one by Jun Tsuji about democratizing software development. Where did it sit in the schedule, and what was it supposed to cover?**

Jun Tsuji's session on the democratization of software development was billed as the close of Day 1 of a Code with Claude event. Its description named two subjects: what the lowered barrier to building software means for Japan, and how to get more involved in the Japanese Claude Community.

For its material, the session drew on two things. One was the global Built with Opus hackathon, where, according to the description, four of the top five winners weren't professional developers. The other was how companies are adopting AI both top-down and bottom-up.